**Version guide: older wordings of Claude Code's Remote Control login errors**

Claude Code renews a Remote Control connection's short-lived credential with the saved claude.ai login token, and its messages about failed renewals have changed across versions. This timeline maps older text to current text.

**Before v2.1.224.** Two messages had other wording:

| Older text | Current text |
| :- | :- |
| `OAuth token refresh failed — re-authenticate, then re-enable Remote Control` | `OAuth token refresh failed — run /login to re-authenticate` |
| `no OAuth token available for recovery (code <N>)` | `JWT refresh failed: no OAuth token — run /login` |

The first current message appears when claude.ai turned down the saved token while Claude Code was reconnecting and a token refresh produced no replacement. The second says that Claude Code looked for a saved token to renew with and found none.

**v2.1.225.** Three messages were added: `Claude.ai login expired`, `Claude.ai login was rejected` and `OAuth token unavailable`. The last of these means Claude Code held no saved token at the moment the connection's credential came due for renewal.

**Before v2.1.238.** Two behaviors differed:

- The cases that now read `Signed out of Claude` were reported as `JWT refresh failed: no OAuth token — run /login`. On those versions, the JWT line could therefore mean that the user had signed out on the machine.
- As soon as one login refresh got no answer, Claude Code stopped Remote Control with `Claude.ai login expired — run /login to restore Remote Control`. On those versions, that line didn't necessarily mean claude.ai had rejected the login.